Margins are thin at a used-book reseller, where an agent enters listings into a desktop inventory program all day. The agent runs on Claude Sonnet 5 with computer use, the capability for operating a computer, and it sends 1080p screen images. The owner asks whether each listing could cost less.

Smaller images are the first thing to try. For computer use workloads on Claude Sonnet 5 that are particularly cost-sensitive, 720p and 1366×768 are lower-cost resolutions that still perform strongly. The ideal setting depends on the use case and has to be found through the reseller's own testing, for example by entering the same batch of listings at each size and comparing results. The effort parameter, which trades intelligence against token spend and defaults to `high` on Claude Sonnet 5, is a second control: experimenting with effort settings can also help tune how the model behaves.